Lucia is building a desktop companion for her team's Claude Code users. One panel should show how much the person has used Claude Code, and she has begun writing her own transcript parser. Another feature should make local folders available remotely from inside her app.

The TypeScript Agent SDK has an alpha function for each job. `readUsageStats()` counts sessions, messages and tokens from local transcripts the way Claude Code's `/stats` command does, so it can replace her parser. `loadRemoteControlHost()` returns functions for serving local folders over Remote Control from an application.

Both functions require Agent SDK v0.3.354 or later. The SDK installs with `npm install @anthropic-ai/claude-agent-sdk`, and Lucia should confirm that her installed release meets that version before she calls either one.